**The de-fluff pass**

The de-fluff pass is a per-round step in hill-climbing a Claude-powered app against an eval. It clears fluff, meaning vague and unfalsifiable advice, out of the prompt. Without it, prompts build up a sediment of such advice as the rounds go by. That buildup has two costs: it consumes tokens, and it dilutes the instructions that matter.